**The `span.*` namespace: model requests and grading**

Events beginning with `span.` in Claude Managed Agents follow two kinds of activity. `span.model_request_start` and `span.model_request_end` mark when model inference starts and when it completes. `span.outcome_evaluation_start`, `span.outcome_evaluation_ongoing` and `span.outcome_evaluation_end` report the grader's progress in outcome-oriented sessions. Compaction of the conversation context is not part of this namespace; it has an agent-level event, `agent.thread_context_compacted`.